**Immersive Mode and Camera Mode in the Zoom Layers API, compared**

The Layers API in the Zoom Apps SDK lets an app build custom video layouts and camera overlays. The Layers API reference in the Zoom plugin's `zoom-apps-sdk` skill (GitHub repository anthropics/knowledge-work-plugins) contrasts its two rendering views, `immersive` and `camera`, as follows.

| Aspect | Immersive Mode | Camera Mode |
|---|---|---|
| Area affected | The entire meeting view | The user's own camera only |
| `drawParticipant` can draw | Any participant | The user only |
| `drawImage`, `drawWebView` | Both supported | Both supported |
| Audience | All participants | Everyone, on this user's feed |
| Browser engine | Standard WebView | CEF (Chromium Embedded Framework) |
| Rendering | On-screen | Off-screen (OSR) |
| Coordinates | CSS pixels | Raw pixels relative to `renderTarget` |
| Concurrency | One immersive context at a time | Can run alongside Presentation mode |

Presentation mode, named in the last row, is the `immersive` view with the `rectangle` cutout, which shows full-width participant video tiles. A second immersive context cannot run next to it, but Camera Mode can.

The modes also differ when the Zoom meeting window changes size. An Immersive Mode app is responsible for moving and resizing its participants and images after a resize. Camera Mode has no such duty, because the `renderTarget` that its coordinates refer to is fixed.

Images and webviews do not separate the two modes, since both can draw them. The deciding differences are how much of the meeting the app changes and whose video it may place.